**My Claude support bot waits for humans to reply, and some of them wander off for a while. When should I move off the 5-minute prompt cache?**

Count the gaps between consecutive requests in your conversations. On any Claude model, the general rule is to use the 1-hour cache duration once about 1 gap in 20 or more lasts between 5 minutes and an hour, provided few gaps run past an hour.

Check your model first, though. Claude Opus 5.5, Claude Sonnet 5.5, Claude Fable 5.1 and Claude Fable 5.2 have their own rules, which override the general one. On those four, it can be cheaper to stay on the 5-minute cache and send keep-alive requests, which are extra requests that refresh the cache before it expires.